The resolution chain is the order in which @Claude's configuration is resolved when `@Claude` is mentioned. The `config-guide` skill of Anthropic's claude-tag-troubleshoot plugin gives it as:

```
channel agent scope  →  workspace agent scope  →  org-level agent
(if one exists)  (if one exists)     (always exists)
```

Agent scopes are overlays bound to a Slack channel or workspace. The most specific scope is consulted first, and anything it leaves unset falls back toward the org-level agent.